As a deduplication key for Claude Managed Agents webhooks, `event.id` works because it is assigned per event, not per delivery: a retry carries the same value. After `client.beta.webhooks.unwrap()` returns `event`, a Python Flask handler checks the ID against its own record, here called `seen_event_ids`, and acknowledges repeats with 204 without processing them again.

```python
if event.id in seen_event_ids:
    return "", 204
seen_event_ids.add(event.id)
```